As a Beta Service, signing in with Claude counts as prerelease software. For an integration, this has two practical consequences. Endpoints, parameters and behavior can all change during the beta, and the feature might not be suitable for production use. Anthropic provides it under your agreement with Anthropic, for example the Commercial Terms of Service, together with the Service Specific Terms.